A product owner asks her team's engineer for a simple sheet showing which model each agent runs on. The engineer plans to get it from Terraform and wonders how much detail about the model a listing will provide.

In items returned by the `anthropic_beta_bedrock_agents` data source of the Anthropic Terraform provider (public beta), `model` gives the model that the agent uses. It is a nested attribute, not a plain string, and a list returns only the model's `id`, which is a string. The engineer therefore reads `model.id` on each item:

```hcl
data "anthropic_beta_bedrock_agents" "agents" {}

output "model_by_agent" {
  value = { for a in data.anthropic_beta_bedrock_agents.agents.items : a.id => a.model.id }
}
```

Here `a.id` is the agent's unique identifier and `a.model.id` identifies its model. That is enough for the sheet, but the list supplies no other model fields.